One list in a Claude request can hold several kinds of tool, and the Go SDK models this with a union that has a matching `Of*` field for each kind. Anthropic-defined tools have their own fields, for example `OfBashTool20250124`. A tool that you defined yourself as an `anthropic.ToolParam` is passed by pointer rather than by value. The union is `anthropic.ToolUnionParam`, the element type of `Tools` in `anthropic.MessageNewParams`, and the field for your tool is `OfTool`.

```go
// addTool is an anthropic.ToolParam
tools := []anthropic.ToolUnionParam{{OfTool: &addTool}}
```